# Code review: a Dockerfile for the self-hosted Agent Proxy

A teammate proposed this image for running Claude Code's self-hosted Agent Proxy (public beta) in a Kubernetes pod:

```dockerfile
FROM debian:bookworm-slim
ARG CLAUDE_CODE_VERSION
RUN apt-get update && apt-get install -y --no-install-recommends ca-certificates curl \
 && rm -rf /var/lib/apt/lists/*
RUN curl -fsSL "https://downloads.claude.ai/claude-code-releases/${CLAUDE_CODE_VERSION:?set with --build-arg CLAUDE_CODE_VERSION}/linux-x64/claude" \
      -o /usr/local/bin/claude && chmod 755 /usr/local/bin/claude
USER 10001:10001
ENTRYPOINT ["/usr/local/bin/claude", "self-hosted-agent-proxy", "run"]
```

**Approved as written.** The Debian base, the `ca-certificates` and `curl` packages, the download to `/usr/local/bin/claude`, and the entrypoint all match Anthropic's example image. Shipping Claude Code instead of the proxy's binary is correct, because `run` downloads that binary into `$XDG_DATA_HOME` when it starts. Make sure that `CLAUDE_CODE_VERSION` is v2.1.352 or later.

**Required change: create the user.** `USER 10001:10001` names an ID, but nothing in the image creates an account entry for it. The proxy's `doctor` command fails its login check without one. Add the `agent-proxy` user, with a group of its own and a home directory, above the `USER` line.

**Required change: turn off auto-update.** Claude Code's auto-update has to be off for this pod. You can do that in the image's settings file for the proxy's user or with the `DISABLE_AUTOUPDATER` variable in the container's environment. The variable takes one line.

```dockerfile
RUN useradd --uid 10001 --user-group --create-home --home-dir /var/lib/agent-proxy agent-proxy
ENV DISABLE_AUTOUPDATER=1
```

**Note for the pod manifest.** If someone later moves `$XDG_DATA_HOME` onto a volume, remember that `run` rejects a folder on that path that another user can write. The top folder of an `emptyDir` falls in that category.